**Q: If I list only three plugins in a per-plugin marketplace entry, the rest are blocked by default, correct?**

No. In a Claude Desktop on 3P entry with `"installationPreference": "by_plugin"` (version 20.3155.0 or later), the `"*"` key in `plugins` sets the level of every plugin that you don't name. If you leave `"*"` out, users can install those plugins themselves, unless `marketplace.json` on a trusted origin sets another level.

To hide everything that you haven't named, say so explicitly:

```json
"plugins": {
  "deploy-guard": "required",
  "expense-policy": "auto_install",
  "*": "not_available"
}
```

`"not_available"` hides a plugin and also stops loading it for users who already have it, so name every plugin that people should keep, spelled as in `marketplace.json`.